A developer at a video-editing company lets users ask Claude for a finished render, and the renders are large. She wants a fetch that breaks off partway to pick up where it stopped instead of starting over.

Her remote MCP server, a connector in Claude's Connectors Directory, returns files through the experimental File Uploads and Downloads extension (`io.modelcontextprotocol/files`), which may get breaking changes. The tool's result lists a download target, an entry saying where the file is, and Anthropic's servers fetch from that address. Claude can fetch the file whole. When the target has `"credentials": "omit"`, Claude can also fetch it in parts or from where an earlier request stopped. She lists the target in the result's `_meta`:

```json
"_meta": {
  "io.modelcontextprotocol/files": {
    "downloads": [
      {
        "name": "render.mp4",
        "mimeType": "video/mp4",
        "size": 20971520,
        "url": "https://download.example.com/d/01JD3V9P4Q?sig=...",
        "credentials": "omit"
      }
    ]
  }
}
```

Her storage also has to answer `Range` requests with status `206`.